A per-seat price noted down some time ago may no longer match what an organization would pay today, since Anthropic can change both prices and plans at its discretion. This holds for the Claude Team plan. Before estimating a Team plan bill, a customer can confirm the current amount for their location by visiting claude.ai/upgrade.